A bike-share operator's agent can't reach the fleet server, which lives on a company-owned address block outside the usual private ranges. The log of the forwarding component repeats a message of this form:

```
IP validation failed: <ip> is not a private address
```

In MCP tunnels on Claude Platform, a research preview feature, the proxy writes this line when the upstream MCP server's hostname resolves outside the RFC1918 private ranges. By default the proxy dials only those ranges (`10.0.0.0/8`, `172.16.0.0/12`, `192.168.0.0/16`) as protection against server-side request forgery.

The developer should first confirm that the logged address really belongs to the fleet server. If it is legitimate, the fix is to add the narrowest CIDR that covers it to `upstream.allowed_ips` in the proxy config. Because setting that list replaces the RFC1918 default, it also needs the private ranges that any other upstream MCP servers use.